**Lab notebook: first private certificate authority on an Arm host with Docker Compose**

*System:* self-hosted Claude Managed Agents on Docker Compose, Arm machine. *Goal:* send risk detection email through an internal SMTP server.

**Entry 1, requirements.** The SMTP server has to offer STARTTLS, present a certificate that the Managed Agents server trusts, and be directly reachable on port 587 unless another port is set. Ours listens on 587, but our own certificate authority signed its certificate, so that authority must be added to the server's trust.

**Entry 2, certificate.** `.env` has no `SSL_CERT_FILE` yet. Saved the authority's certificate as `ca.pem` next to `docker-compose.yml` and made it readable:

```bash
chmod go+r ca.pem
```

Uncommented the mount to `/etc/cma-server/ca.pem` in `docker-compose.yml`. Our `cma-server` service has a `volumes:` list of its own, so the mount went there as well. Added `SSL_CERT_FILE=/etc/cma-server/ca.pem` to `.env`.

**Entry 3, restart.** A restart fails any check in progress, so waited until none was running. Opened a terminal with no `ANTHROPIC_`, `CMA_`, `SSL_CERT_` or proxy variables and set the `COMPOSE_FILE` value that started the stack.

```bash
docker compose up -d --force-recreate cma-server
docker compose ps cma-server
```

Status read `healthy`. Anything else would have meant reading `docker compose logs migrate cma-server`.

**Entry 4, test.** The Arm host needs `linux_arm64` in the path where other hosts use `linux_amd64`:

```bash
docker compose exec cma-server /opt/cma-server/bin/linux_arm64/cma-server check-mail \
  -config /etc/cma-server/config.yaml -to user@example.com
```

**Entry 5, reminder.** At every upgrade, copy `ca.pem` and redo the `docker-compose.yml` edits before starting the new stack.